Is the status code needed once, or for every Claude API request the client makes? That question picks the tool in the beta Anthropic Rust SDK. For every request, write a closure that reads `response.status()`, wrap it with `middleware::from_fn()` as `log`, and register it:

```rust
let client = ClientBuilder::from_env().middleware(log).build()?;
```

For a single call, where you may also want `response.headers()` and `response.into_body()`, add `with_response()` to that call:

```rust
let response = client.messages().create(params).with_response().await?;
println!("{}", response.status());
```